Claude for Teachers is Anthropic's free offering for US K-12 educators and districts. It gives them access to premium Claude features, including teaching skills and a connection to evidence-based curricula aligned to state standards. Anthropic makes it available both to verified individual teachers and to schools and districts, whose leaders can bring it into one workspace at no cost.